**The `(child_id, *, parent_id)` signature in organization methods (Anthropic Python SDK, beta)**

Signatures such as `remove(user_id, *, workspace_id)` appear across the nested resources under `client.beta.organization`. The `*` makes the argument after it keyword-only, so the child resource ID can be passed by position while the parent ID must be named. Which ID is the parent depends on the resource: it is `workspace_id` for `workspaces.members` and `service_account_id` for `service_accounts.workspaces`. The `list` and `add` methods differ, because their positional argument is the parent ID.

```python
# client: an SDK client
client.beta.organization.workspaces.members.remove(user_id, workspace_id=workspace_id)
client.beta.organization.service_accounts.workspaces.remove(
    workspace_id, service_account_id=service_account_id
)
```